**Line-by-line commentary: a Python loop that writes its own history**

The snippet uses the beta tool runner in the Claude Python SDK, created by `client.beta.messages.tool_runner(..., max_iterations=10, ...)`. After every tool call it adds an instruction for Claude.

```python
for message in runner:
    if message.stop_reason != "tool_use":
        continue
    tool_response = runner.generate_tool_call_response()
    if tool_response is not None:
        runner.append_messages(
            message,
            tool_response,
            {"role": "user", "content": "Answer in one sentence."},
        )
```

*The `stop_reason` test.* `generate_tool_call_response()` runs the turn's tool calls, and it does so even for a turn that stopped with `schema_enforcement_failed`, the stop reason that models later than Claude 5.5 can give in the rare case of a response not matching its schema. Calling it only on `tool_use` prevents that. The option `run_tools_eagerly` opens a similar gap in another way, because a complete call can run before the turn stops, so it stays off for tools with side effects. TypeScript has both features under the names `generateToolResponse()` and `runToolsEagerly`.

*The `None` test.* With no tool response there is nothing to append, and the state is left alone.

*The three arguments.* `append_messages()` tells the runner that you are managing history, which cancels its automatic append for this iteration. Neither the assistant message nor the tool result would reach the history otherwise, so `message` and `tool_response` come ahead of the follow-up. Keeping the conversation valid falls to this code.

*What the snippet isn't needed for.* Raising the token limit takes no takeover in Python. The line `runner.set_messages_params(lambda params: {**params, "max_tokens": 2048})` alters the request parameters only, and the runner goes on appending the assistant message and tool result by itself.